Google Cloud (Anthropic managed) exposes the Claude API's Retrieve Message Batch results endpoint at `claude.googleapis.com`. The Google Cloud project and the workspace ID both go in the URL, along with the location `global`, and the usual batch results path follows `/invoke`. The bearer credential is an access token printed by `gcloud auth application-default print-access-token`.

```bash
curl https://claude.googleapis.com/v1/projects/$ANTHROPIC_GOOGLE_CLOUD_PROJECT/locations/global/workspaces/$ANTHROPIC_GOOGLE_CLOUD_WORKSPACE_ID/invoke/v1/messages/batches/$MESSAGE_BATCH_ID/results \
    -H 'anthropic-version: 2026-10-21' \
    -H "Authorization: Bearer $(gcloud auth application-default print-access-token)"
```